The web fetch tool on Claude Platform is a server tool that retrieves the full content of a webpage or PDF during an API request. Once the tool is in the request's `tools`, Claude decides when to call it, and the trigger is a request that points at a specific page or document. A URL written in the conversation counts, and so does a URL that came back in a previous tool result. A prompt such as "Summarize this article: `<url>`" therefore causes a fetch.